**Which "fire drills" does the Claude Code data engineering webinar have in mind?**

Anthropic's "Claude Code for Data Engineering" webinar names three situations that data engineers know well. In the first, a pipeline breaks, and nobody knows the cause or what is impacted downstream. In the second, a user reports data staleness, and tracking down the upstream failure takes hours. In the third, the value of a KPI (key performance indicator) changes, and the reason is "buried under 3 simultaneous PRs," meaning pull requests. These examples introduce the reactive work that, according to the webinar, Anthropic's data engineering team hands to Claude in large part.